Testing is finished on a drawing-review procedure for an architecture firm's Claude tools, but the folder lives on one designer's machine. Other developers at the firm want to use it, and the IT lead wants to know later who maintains it.

The folder is an Agent Skill, and deploying it takes two actions. First, upload it through the Skills API (`/v1/skills`), which gives it workspace-wide access, so all workspace members can use it. Sharing works differently on Claude Models on Google Cloud (Anthropic managed). Second, document the Skill in the firm's internal registry, a catalog that the organization maintains itself. The entry records the purpose (drawing review), the owner (the team or individual responsible for maintenance), and the deployed version.